A developer at a subscription business typed her onboarding steps from memory. The outside service shows as connected and her credentials are current, yet the step that creates a customer still fails.

The last item on the MCP connection checklist in Anthropic's "The Complete Guide to Building Skills for Claude" is to verify tool names. An MCP server offers named tools for a service, and a skill refers to them by name, as in this line from the guide's onboarding example:

```
Call MCP tool: `create_customer`
```

The guide states that tool names are case-sensitive, so a name with different capitalization is not the correct name. When a skill loads but its MCP calls fail, the advice is to confirm that the skill references the correct MCP tool names and to check the MCP server documentation. The developer compares each name in her SKILL.md with that documentation, letter by letter.